Finding out why an eval passed or failed requires more than the eval CLI in Anthropic's StockPilot workshop, since that CLI reports PASS/FAIL. Participants debug by reading session transcripts in the Console, where each Claude Managed Agents session lists the tool calls made, the Bash commands executed in the sandbox and the skill files that were loaded. A first such session is created by putting a question to the starter agent:

```bash
uv run stockpilot --agent starter "What's the stock for SKU-0042 at WH-EAST?"
```